**What `invalid_target_model` asks the caller to change**

`invalid_target_model` is a `reason` in the `usage.fallback_credit` object of Claude Platform's fallback credit beta. It reports that the model on the retry isn't a permitted fallback model for this refusal. The credit token can still be redeemed by sending the retry to a permitted model, as long as that happens inside the token's lifetime of 5 minutes from the refusal.